A developer who wants to embed a Zoom meeting in a web or mobile app, implement joins through the Meeting SDK, or build a meeting lifecycle flow has a dedicated workflow in the Zoom plugin for Claude. The same workflow serves someone who is still deciding between the Meeting SDK and the Video SDK. It is invoked with this slash command:

```
/build-zoom-meeting-app
```

Behind the command is the skill named `build-zoom-meeting-app`. The plugin is partner-built and sits in the anthropics/knowledge-work-plugins repository on GitHub.